The `tunnel-connect` Secret must not be deleted from a Kubernetes install of a Claude Enterprise MCP tunnel. `tunnel-ca` or `tunnel-tls` is protected for as long as `values.yaml` names it. Installs using a setup token or the "Your own CA" option have one more to keep, the `mcp-tunnel` Secret, since it holds the certificate authority (CA) key that renews the server certificate.